**Tool search: when to use it**

Tool search is a feature for AI agents built on Claude that keeps tool definitions out of what Claude reads until Claude looks a tool up. A tool definition is the text that tells Claude what a tool does. The feature fits an agent that meets two conditions: it has 10 or more tools, and most of those tools aren't needed in every request. In that situation, tool search makes each request smaller because the definitions of unused tools are not part of what Claude reads.